A log line for every request that a Python application sends to the Claude API is available by setting one environment variable. The Anthropic Python SDK, which relies on the standard library `logging` module, produces that output at the `info` level, and it has a `debug` level too. Either level is chosen through `ANTHROPIC_LOG`:

```bash
export ANTHROPIC_LOG=info
```